**Recording an estimator's correction to a geometry estimate**

An estimator reviewing the drafted model of a part may correct it instead of simply accepting it, and that change has to leave a record. The geometry estimate is then emitted again with the status `confirmed`, along with the person who confirmed it and the time. The correction itself is kept in `approval.note`. This handling belongs to Gate 3 of the `rfq-to-quote` skill in the Claude for Manufacturing plugin.